**Seeing `"ignored"` in my handler's responses**

*Some deliveries to my self-hosted Claude Managed Agents webhook handler, copied from the Python sample, return `{"status": "ignored"}` with a 200. Did something break?*

Nothing broke. That response is the sample's event filter at work. Once the signature check passes, the handler reads `event.data.type` from the verified event and compares it with the single event that should start the worker:

```python
if event.data.type != "session.status_run_started":
    return {"status": "ignored"}, 200
```

Every other event type receives that 200 response, and no work begins. An "ignored" reply therefore tells you the delivery verified correctly but carried a different event type. A delivery that fails verification never reaches this line, because it was already answered with 401. The worker feature is in beta.